**Marking standards, tasks, asides and hints**

Four sorts of content get set apart in documents made by Anthropic's k12-lesson-differentiation skill. The target standard, an artifact's single anchoring fact and usually shown once, uses `kind: special`. Anything students do as a task uses `kind: student-task`. An aside for the teacher's eyes that goes unspoken uses `kind: teacher-note`, and a worksheet reminder like a hint card uses `kind: student-note`. Sentence supports that students write from are excluded and sit as plain text by their task. These kinds belong to the `callout` block of `differentiation.json`:

```
{type: callout, kind: special|student-task|teacher-note|student-note, label, text}
```